**How would a Skill even map onto a repo? One file, one branch, one repo each? New to Agent Skills, sorry if that's basic.**

Think one folder per Skill. An Agent Skill is a directory that contains `SKILL.md` along with any files bundled with it, and that directory fits naturally as a single Git-tracked folder.

Treat the repository as the single source of truth for those files. This matters most once you deploy the same Skill to several surfaces, because custom Skills do not sync across the Claude API, claude.ai and Claude Code. Each surface holds its own uploaded copy, and Git is the place that defines what all of those copies should contain. Keeping them consistent with the repository takes a synchronization process that your organization implements itself.